Moving from one client engagement to another in the privacy-legal plugin (Anthropic's claude-for-legal repository) comes down to rewriting one line in the practice-level CLAUDE.md, the practice profile, so that it says `Active matter: <slug>`, where the slug names the matter's folder. Before that edit, the plugin's matter-workspace skill checks for `matters/<slug>/matter.md`; a missing file leads to an offer to create the matter with `/privacy-legal:matter-workspace new <slug>`. After the edit, a summary of matter.md is displayed as a check that the correct matter was chosen. This sequence is run by `/privacy-legal:matter-workspace switch <slug>`.